A beekeeping app sends hive-inspection chats to `claude-sonnet-5-5` and plans to try `claude-haiku-5-5` next spring. To carry each hive's history forward, the developer wrote a script that stuffs all past inspections into the prompt, reasoning that a script works no matter which model answers.

The Claude memory tool offers the same independence from model choice. All Claude models can use it through the Messages API, where its status is Available, and it is a stable feature. Both of the app's models are supported.

The tool replaces loading everything up front with reading on demand. Inspection notes go into files under `/memories`, and Claude requests only the files it needs, which keeps the context window on the current hive. The application runs each requested operation against its own storage, validates every path against directory traversal, and returns the outcome in a `tool_result` block.